**Q: I'm new to cold outreach and honestly a bit lost. In the four-message cold sequence from the outreach-composer skill in Anthropic's Small Business plugin, which email tends to do the most work?**

The skill points to message 3, sent on day +11. It calls this the message that most owners skip and the one that most often works. The idea is to send something the prospect can use whether or not they ever buy from you. The skill's examples are a relevant code change, a seasonal warning, or a benchmark. Its explanation for why the message gets read is that it is the only one in the sequence that isn't asking for something. Keep it within the 80-word ceiling.